Three small updates to the Claude library have gone into a freight broker's email-sorting service, each raising only the middle number. The engineer hoped that one of them would carry the service onto Claude's newer interface edition, and none did.

That result is expected with the Anthropic Python SDK. A version such as 2.0.0 starts with the major number, followed by the minor number, and the Claude API version is tied to the major one. Requests use the API version that was current when the SDK's major version was released, so minor updates leave the service on the same API version. Moving to a new API version means upgrading to a new major version of the `anthropic` package. To reach `2026-10-21`, the engineer upgrades to major version 2, since 2.0.0 is the first release to use it, and follows Anthropic's guide "Migrating to API version 2026-10-21."